`/telegram:access` is the command in the Telegram plugin for Claude Code that manages the plugin's access control. Three things are managed through it: pairing, allowlists and policy. The plugin it belongs to is a Telegram channel for Claude Code, described in the Claude plugin marketplace as a messaging bridge.

```
/telegram:access
```